**When quickly sent messages share one turn**

Suppose an application using the TypeScript Agent SDK sends three regular messages (none marked `isSynthetic: true`) in rapid succession, each with its own `uuid`. Claude Code may combine them into one turn. Normally a turn opened by a regular message keeps answering that message from start to finish, but after a merge the singular echo field, `user_message_uuid`, names just the third message. Code waiting on the first or second would miss its reply. The plural list `user_message_uuids`, available from Agent SDK v0.3.259, is the place to look.

```typescript
function covers(result: { user_message_uuids?: string[] }, sentUuid: string) {
  return result.user_message_uuids?.includes(sentUuid) ?? false;
}
```